**Side by side: calling Claude from an iPhone app and from a web page**

An iPhone app and a web page both run on a user's device, yet Claude Platform treats them differently.

**The native app.** App Attest lets an iOS or macOS app call Claude straight from the device. The developer registers the app, and the app gets a short-lived access token that reaches Messages and token counting in one workspace. No key has to be created, copied, or rotated.

**The web page.** Code in a browser is readable by anyone who uses the page, and so is any credential inside that code. The typical arrangement therefore adds a step: the front end calls your own back end, and the back end holds the credential and calls the Claude API.

**The direct route from a browser.** It exists, with conditions. A request sent from a browser is a cross-origin (CORS) request, and the Claude API accepts it only if it includes the header `anthropic-dangerous-direct-browser-access: true`. The Claude TypeScript SDK adds that header when you set `dangerouslyAllowBrowser` to `true`. Two limits remain:

* The key is exposed to the page's users, which is acceptable only in certain cases.
* Some organization and workspace settings block browser requests whether or not the header is sent, and the SDK option doesn't get around them.

| Client | Usual path to Claude | Where the credential sits |
| --- | --- | --- |
| iOS or macOS app | Direct, with App Attest | A short-lived token for the app |
| Web page | Through your back end | On the back end |